**Comparing two classes in one Java codebase: one non-beta, one beta**

A support application uses the Claude API Java SDK in two places. The classes do related work, but their imports do not overlap.

`TicketTriage` calls `client.messages()`. It works with the bash and text editor tool classes, sends tool results back, and marks a block as cached:

```java
import com.anthropic.models.messages.ToolBash20250124;
import com.anthropic.models.messages.ToolTextEditor20250728;
import com.anthropic.models.messages.ToolResultBlockParam;
import com.anthropic.models.messages.CacheControlEphemeral;
```

`KnowledgeLookup` calls `client.beta().messages()`, because it connects to an MCP (Model Context Protocol) server and uses context editing, and both features are on the beta endpoint:

```java
import com.anthropic.models.beta.messages.BetaMcpToolset;
import com.anthropic.models.beta.messages.BetaRequestMcpServerUrlDefinition;
import com.anthropic.models.beta.messages.BetaContextManagementConfig;
```

| Concern | `com.anthropic.models.messages` | `com.anthropic.models.beta.messages` |
|---|---|---|
| Tool classes | `Tool*` | `BetaTool*` |
| Content block parameters | `ContentBlockParam`, `TextBlockParam`, `ToolUseBlockParam`, `ToolResultBlockParam` | |
| Cache marker, structured messages | `CacheControlEphemeral`, `StructuredMessage*` | |
| MCP | | `BetaMcpToolset`, `BetaRequestMcpServerUrlDefinition` |
| Context editing | | `BetaContextManagementConfig` |

The table places each named class in the package that defines it. The left column serves `TicketTriage` and any other caller of `client.messages()`; the right column serves the beta path.

If someone later asks for an MCP server in `TicketTriage`, the change is larger than one new import. The MCP types go with the beta client path and with the `MessageCreateParams` from the beta package, so the call and the request type would both move.